**Getting a plan centered on what matters this week**

Suppose client meetings and a budget proposal are the week's main concerns. A bare request such as "Plan my week" gives no hint of that, and the search takes in every meeting and email. Extending it to "Plan my week, focusing on client meetings and budget proposal items" identifies the calendar entries and threads that deserve priority. Being specific about timeframes and priorities in this way makes Claude's search of connected calendars and email more effective.